# Troubleshooting a Claude Code plugin manifest

Each entry below traces a symptom to a key in `.claude-plugin/plugin.json`, the manifest of a Claude Code plugin.

**An older installation reports `Unrecognized key`.** Look for `engines`, the object that gives supported Claude Code versions as a semver range, for example `"engines": { "claude-code": ">=2.1.400" }`. The field requires v2.1.323 or later, and v2.0.15 through v2.1.75 reject a manifest that has it. Remove `engines` to keep the plugin working on those versions.

**Files in `commands/` stopped loading.** Setting the `commands` key replaces the default `commands/` scan, so only what the key lists is used. It accepts flat `.md` command files, directories of them, or an object that maps each command name to a `source` or `content`:

```json
{
  "name": "deploy-tools",
  "commands": {
    "status": { "source": "./commands/status.md" },
    "about": { "content": "Explain what the deploy-tools plugin provides." }
  },
  "agents": ["./agents/reviewer.md"]
}
```

**A folder given to `agents` isn't accepted.** Unlike `commands`, the `agents` key takes only agent `.md` files. Name each file individually, and include all of them, because the key also replaces the default `agents/` scan.

**Monitors don't run.** Plugin monitors don't start when Claude Code is run with the `-p` flag. Otherwise, check where they are declared. `experimental.monitors` is either a path to a `.json` file holding the monitors array or the array written inline, and it defaults to `monitors/monitors.json`.

**An MCP server uses an unexpected config.** Entries in `mcpServers` are loaded together with the plugin's `.mcp.json`, and a server name declared later replaces an earlier one. Search both places for a repeated name.